**Will Claude answer out loud after I dictate a prompt?**

*I spoke my question using the microphone icon in Claude for Android and expected to hear a reply, but I only got writing on the screen. Did something break?*

Nothing broke. That microphone icon in the chat input field starts dictation, and dictation produces a text exchange on both sides. In Claude for iOS and Claude for Android, the prompt you dictate automatically appears as text in the chat window, and Claude's response also comes in text format. A spoken reply belongs to a different feature, voice mode, which is a full spoken conversation where you talk and Claude talks back.